A code-review bot runs on Claude Platform on AWS. Its team retired an Amazon S3 bucket, tried to delete the entry for it, and couldn't. Someone proposes removing Anthropic's IAM roles and calling the job finished.

This is expected behavior for Enterprise Frontier Safeguards (EFS) customer-owned storage, which is in beta. On Claude Platform on AWS, a storage destination can't be deleted once a workspace has used it. It keeps showing as **Draining**, the status for a bucket that a workspace used before and none uses now. The team should plan to keep the bucket along with Anthropic's access to it. More generally, anyone who can't delete a **Draining** storage destination should talk to their Anthropic account team before removing Anthropic's access, so the roles stay until that conversation has happened.